When the expected "connected" status never appears in claude.ai, the OAuth check for an MCP server behind a Claude Enterprise MCP tunnel has failed. A passing check shows that status as soon as a member, working on a device that can reach the authorization endpoint, has signed in and approved access. After a failure, the next step is to take the symptom you saw and match it against the sign-in troubleshooting entries for MCP tunnels in Claude Enterprise.